`/apollo:prospect`, a skill of the Apollo plugin for Claude Code and Cowork, shows its results as a ranked table with this header, where ICP means ideal customer profile:

```
| # | Name | Title | Company | Employees | Revenue | Email | Phone | ICP Fit |
|---|---|---|---|---|---|---|---|---|
```

A summary follows the table, reporting how many leads were found, across how many companies, and how many credits were consumed.